**The `rubric` field of `user.define_outcome`**

`rubric` is a required field on the `user.define_outcome` event, which defines an outcome for a session in Claude Managed Agents (beta). It is an object whose `type` selects one of two forms. With `type: "text"`, the rubric is written inline in `content`. With `type: "file"`, the rubric is a file referenced by `file_id`.

```json
{ "type": "text", "content": "The workbook includes a summary sheet." }
```

```json
{ "type": "file", "file_id": "file_01..." }
```